**We pin the certificate for `api.anthropic.com`. Is that a problem?**

*Our HTTP client pins the intermediate certificate for the Claude API host. I figured only leaf pins were fragile, so we can leave it.*

Remove it. Both leaf and intermediate certificate pins should go, because the TLS certificates for `api.anthropic.com`, `platform.claude.com`, and `claude.ai` are changing to P-384 keys. P-384 is the curve that TLS settings also call `secp384r1`.

Most clients need no changes for this switch, but two things are worth doing now: take out those pins, and check that your client or proxy supports P-384. For the check, request `https://code.claude.com/docs`, which uses P-384, with the same client, proxy, and TLS settings that you use for Claude.